Dmitri keeps a spreadsheet of expected software versions for a retail chain's head office. He had noted one version number for the Claude app, and the machines received one whose final digit was different. He suspects a misconfiguration.

On Claude Desktop's `staggered` release channel, the slower channel selected with `releaseChannel`, this is normal. Anthropic picks a tested release from the default `stable` channel, and if it has fixed something in that release since, `staggered` gets the fixed version. Only the last part of the version number differs.

For example, v19.9903.0 and its fix v19.9903.1 came out on a Thursday, and Anthropic moved `staggered` to v19.9903.1 on the next Thursday. Dmitri can match on the earlier parts of the version number and expect that the last part may change when a fix exists.